**Pending advisor calls**

A pending advisor call is a call to the Claude API advisor tool (beta `advisor-tool-2026-03-01`, used to consult a second model) that has not yet been resolved. This state arises after `pause_turn`, or with `tool_use` in the same turn. For as long as the call is pending, the advisor tool has to stay in `tools`: a request sent without it returns a 400.